**Questions and answers on the small-business plugin's artifact rules**

These answers draw on `artifact-style.md`, the shared file that sets the look of HTML pages (artifacts) in Anthropic's small-business plugin.

**Can a page ship in light mode only?**
No. Skipping dark mode is on the file's list of things not to do, and much of the guide is there to keep a page from becoming unreadable in the other theme.

**How are the two themes arranged?**
In three blocks of tokens (shared CSS variables). Bare `:root` carries the light theme. A `prefers-color-scheme` media query, guarded by `:not([data-theme="light"])`, comes next. Then `:root[data-theme="dark"]` repeats the same values. The arrangement lets an explicit toggle win whichever way it is set.

**Is a Copy button that calls the clipboard API enough?**
Not by itself. The sandbox can block the clipboard API, so skills are told to test it and to ship the fallback, which selects the text for manual copying.

**May a skill design its own ending?**
Every artifact ends identically. The footer is quiet and small, sized with `--text-xs` and colored with `--line`. In the sample, the bold name is "Cash Flow Snapshot":

```html
<footer class="page-footer">Generated by <strong>Cash Flow Snapshot</strong> — Small Business</footer>
```

**Should theme CSS and component markup be pasted into a skill's SKILL.md?**
They should not, because the style rule is not allowed to enlarge SKILL.md files. The delivery step is one line that names the specific components used: "Render the result using the house artifact style (`../../shared/artifact-style.md`)," and the CSS and component detail all remain in the single shared file.